**I'm signed in when I run `supplier-escape-to-alternate-source`, so I assume my account name goes on the approval automatically. Is that how it works?**

It is not. This skill, part of the Claude for Manufacturing plugin, instructs Claude to ask for the name on an approval and never to take it from the account. That is one of three rules it follows from the plugin's `shared/replies.md` file. The second is that a record handed to another skill gets saved and summarised, never pasted as raw YAML. The third is that memory blocks are written where the plant's memory lives.